**Zoom Video SDK on Windows, captions coming out in the wrong language. Fix?**

Set the spoken language explicitly. The live transcription guide in the partner-built Zoom plugin (anthropics/knowledge-work-plugins repository) attributes wrong-language output to the spoken language not being set correctly. Its fix uses the example's `TranscriptionManager` wrapper, called `manager` below: loop over `GetAvailableLanguages()`, match the ID you want with `wcscmp`, and pass that language object to `SetSpokenLanguage`. For English, the ID is `en`:

```cpp
auto languages = manager->GetAvailableLanguages();
for (auto lang : languages) {
    if (wcscmp(lang->getLTTLanguageID(), L"en") == 0) {
        manager->SetSpokenLanguage(lang);
        break;
    }
}
```

`SetSpokenLanguage` takes an `ILiveTranscriptionLanguage*` rather than a code string, which is why the loop looks up the object first.